The `clearance` skill in Anthropic's `ip-legal` plugin (anthropics/claude-for-legal repository) tells Claude to run its similar-marks search against whatever integrations are connected. It names Solve Intelligence, CourtListener and Descrybe, and allows any other MCP that is available. When no such connection exists, Claude is instructed to say so in the output and to continue with the likelihood-of-confusion factor analysis only.